More than 110 Autodesk products, written as "110+ products" in the Claude marketplace listing, are covered by one MCP server that feeds AI agents from Autodesk's official documentation. The listing says the direct link to that documentation is what makes accurate, real-time answers possible across those products. The server making this claim in its listing is the Autodesk Product Help MCP Server.